**Claude Compliance API data for Claude Platform**

For Claude Platform customers, the Claude Compliance API provides activity feed events of two kinds. Admin and system events include member and workspace changes, API key creation and account settings. Resource events include file creation, downloads and skill changes. Conversation content, meaning prompts and model responses, is not available through the Compliance API for Claude Platform.